**Q: I've always kept tool descriptions to one short line and put my effort into the schema. Isn't shorter better?**

For tool definitions in the Claude Messages API, one line is too little. A definition has four parts (`name`, `description`, `input_schema` and the optional `input_examples`), and the `description` does the most of them. Claude reads it, along with the user's request, to decide whether to call the tool.

Aim for at least three to four sentences, and write more if the tool is complex. In a Claude Academy demo recorded in September 2026 on Claude Sonnet 5 (`claude-sonnet-5`), six thin tools with one-line descriptions scored 14 of 30 test questions, while three consolidated tools with rewritten definitions scored 26. Results may differ on newer models.